**Q: What permissions does EFS onboarding need? I'm a Developer, and my manager is our Organization Admin.**

That depends on which route you take. For Enterprise Frontier Safeguards (EFS) onboarding calls through the API, the credential needs the Developer role or higher, so your role is enough. It must come from the organization that carries your customers' traffic.

Marking a customer in the Claude Console is done as an Organization Admin, which makes that route your manager's job. Whichever route you choose, your organization has to be set up to offer EFS before onboarding starts.